An onboarding helper for junior .NET engineers should let Claude use tools hosted on a remote server. The developer has been copying each tool's definition into his own code by hand.

With the Anthropic C# SDK, tools from the MCP C# SDK (`ModelContextProtocol`) work directly with an `AnthropicClient` exposed through `IChatClient`, the interface from `Microsoft.Extensions.AI.Abstractions`. He connects an `McpClient` to the server, lists its tools into `ChatOptions`, and passes those options with the prompt:

```csharp
using Anthropic;
using Microsoft.Extensions.AI;
using ModelContextProtocol.Client;

AnthropicClient client = new();

IChatClient chatClient = client.AsIChatClient("claude-opus-5-6")
    .AsBuilder()
    .UseFunctionInvocation()
    .Build();

McpClient server = await McpClient.CreateAsync(
    new HttpClientTransport(new() { Endpoint = new("https://learn.microsoft.com/api/mcp") }));

ChatOptions options = new() { Tools = [.. await server.ListToolsAsync()] };

Console.WriteLine(await chatClient.GetResponseAsync("Tell me about IChatClient", options));
```

`ListToolsAsync()` supplies the tool list, so the hand-copied definitions can go.